**No new format to learn for deployment caps**

Anyone who has capped a single session already knows how to cap the sessions a deployment launches in Claude Managed Agents (beta). Write the dollar figure as cents in a string, so $20 becomes `"2000"`, and place it in this JSON:

```json
{"budget": {"type": "limit", "max_list_cost": {"amount": "2000", "currency": "USD"}}}
```

This is the session `budget` object, reused unchanged. Deployment create requests accept it, and deployment update requests do too.